# Exit code 0 with no output

For a Claude Code `PreToolUse` hook, which runs before a tool call executes, exit code 0 with nothing printed means the hook has no decision to report. The tool call then continues through the normal permission flow. Silence is not approval: a hook is able to deny a call, but one that says nothing has not approved it. A script typically ends its harmless branch this way:

```bash
exit 0  # no decision; normal permission flow applies
```